Every semester, staff at Marcus's university move between the admissions office and the grants office, and he has a recurring reminder to adjust each person's Claude budget after the reshuffle. The university has a Claude Enterprise organization on usage-based billing, and both offices are groups with their own per-user monthly spend limits.

The reminder is unnecessary for these limits, because group spend limits follow membership automatically. A user inherits a group's limit as soon as they join the group and loses it as soon as they leave. Marcus only has to update who belongs to which group.

This is relevant only to usage-based billing organizations. A person who also has an individual limit stays under it after a move, since individual limits always override group limits. The org-wide limit stays the hard ceiling throughout.